A 79% cut in average time to market for new features is a headline number in one of Anthropic's customer case studies. Features that had taken 24 working days on average to reach the market took 5 days. The case study reports this drop for the engineering teams at Rakuten, the Japanese technology company, who were using Anthropic's AI coding tool Claude Code.